**`duration_minutes` stays null during an outage**

`duration_minutes` is an integer-or-null field in the downtime record of the claude-for-manufacturing plugin. While `ended_at` is null and the machine is still down, it stays null and is never computed as zero. A zero would place an ongoing outage last in a log sorted by minutes, which the contract calls exactly backwards. The contract describes the rule as `absent-is-not-zero.md` applied to one field.

```yaml
ended_at: null
duration_minutes: null
```